Pointing a Claude Tag `oauth2_jwt_bearer` credential at a new `token_endpoint` requires resending `private_key`, which then replaces the stored key. The same holds for changing any `auth` setting, such as `scope`, or for letting a credential match new requests, such as by adding or swapping a host. Other types resend their own secret: `key` for `gcp_service_account_key`, `username` plus `password` for `basic`, and the complete `headers` list with values for `bearer`. Without it, the beta, Enterprise-only Claude Tag API answers `400` with `credential_auth_required`.